**If my server denies a prompt through Inference hooks, has the model already seen it? And is there any record afterward?**

A denied request never reaches the model. Anthropic waits for the verdict from your AI security server, the HTTPS service your Claude Enterprise organization configured, and a `deny` rejects the request before inference runs. Each denial is recorded in your organization's Activity Feed.

The verdict itself is a small JSON object. This one lets inference proceed normally:

```json
{"action": "allow"}
```

A deny verdict also carries the user-facing reason, which your server supplies in the `deny_reason` field.